**Q: OK, the user approved, my MCP client has the authorization code, and the issuer check passed. How do I get from here to actually calling the server?**

You're at the last steps of the Model Context Protocol (MCP) authorization flow, as defined for HTTP-based transports in specification version 2026-07-28. Send a token request to the authorization server that includes `code_verifier` (the PKCE value generated before the browser was opened) and the `resource` parameter. The authorization server responds with an access token and possibly a refresh token. Your client then sends its MCP request to the MCP server with the access token and receives an MCP response. Communication between client and server continues with the valid token.